**`file_id` and the Files API in a Skills workflow**

A `file_id` is the identifier that a beta Messages response carries for a file that Claude created with a skill such as `xlsx`. The file itself is made in Claude's code execution environment, not on the caller's computer. As described in the Claude Cookbook Skills tutorial (October 14, 2025), the application pulls the `file_id` out of the response and then uses the Files API to download the file. Downloading requires the `files-api-2025-04-14` beta, which the request lists next to `code-execution-2025-08-25` and `skills-2025-10-02`.